**CA revocation on a Claude Enterprise MCP tunnel**

Revoking a certificate authority (CA) on a Claude Enterprise MCP tunnel takes effect at once. Any install that still uses the revoked CA has its requests fail immediately. The failures continue until one of two things happens: an Owner (Owner or Primary Owner) adds that CA again, or you replace it. The CA replacement procedures place revocation of the old CA after a passing tool-call test of the tunnel.